Zoom's Webhook Subscriptions API, as described by the subscriptions reference in the Zoom plugin of Anthropic's knowledge-work-plugins repository, works on one path, `/webhooks/options`. `POST` creates a subscription, `GET` returns the endpoint URL and the events list, and `PATCH` updates the subscription with a body holding an `events` array. The create call sends both the URL and the events:

```bash
POST /webhooks/options
```

```json
{
  "notification_endpoint_url": "https://your-server.com/zoom/webhook",
  "events": [
    "meeting.started",
    "meeting.ended",
    "meeting.participant_joined",
    "recording.completed"
  ]
}
```